**I'm piloting Claude Tag in one Slack channel and staring at the Channel instructions box. Is there special syntax? What do people write?**

Write short, plain-language guidance. Channel instructions, found on the channel's Configure page, are standing guidance that Claude Tag reads in every session in that channel, and they outrank channel memory. They cover tone, scope, what to route to a human, and what never to touch. A pilot channel's instructions might read:

> Keep answers short and cite the dashboard you used. Only take on reporting questions for this team. Route anything about customer contracts to a human. Never touch production configs.

Each of those four sentences handles one of the four topics, in the same order.